"How Warp builds self improving agents on Claude" is an on-demand webinar hosted on claude.com. In it, Zach Lloyd, founder and CEO of Warp, joins Anthropic's Applied AI team for a technical look at self-improvement loops, the process by which an agent learns from the feedback people give it. The featured speakers are Lloyd, Carly Ryan of Applied AI at Anthropic, and Tina Karraz, a Growth AE at Anthropic.